**Worked example: the alts platforms come back empty**

Suppose an advisor runs the alts-brief skill from Anthropic's Claude for Financial Advisors plugin on "the Whitmore Trust". Claude's tool search finds tools for both Orion Connect and Addepar, so either could supply the liquid book and IPS target (Step 2), and the advisor has to name one as the book of record.

Claude dispatches the Step 1 alts reads to iCapital, Addepar and CAIS through the `source-extract` subagent. Because the book-of-record question is open, Addepar is handed only the alts fields. All three return `NOTHING FOUND`.

That status means each platform was reached, was searched and holds nothing for the trust. The skill has Claude record an empty result along with the search each read reports. A "— pending" row would be wrong, as it says data is on its way. Asking the advisor to choose among candidates would also be wrong, as it says someone else turned up.

No read has identified the trust, and reading Orion Connect to find it may look like the next move. The skill rules it out, naming the pattern directly: "It isn't in this one, so let me check the other". The question is due as soon as the alts reads return, whatever they returned, so Claude asks which platform holds the liquid book, using the name as the advisor gave it. It does not guess, and it would not merge two platforms' liquid figures.

If the advisor names Orion Connect, only Orion Connect gets the Step 2 read. Addepar's Sources entry reports its Step 1 status and says its liquid book wasn't read. If the advisor names Addepar, its Step 2 fields go out in a second read.